Marta and her brother each use the Claude for Small Business plugin. She runs a one-woman translation business on an individual plan, and he works at a logistics firm on a Team plan. Before connecting her accounting software, she asks him how Anthropic uses the data, expecting his answer to cover her as well.

His answer may not apply to her, because how Anthropic uses data depends on the Claude plan. One policy covers individual plans, and another covers Team and Enterprise plans. Marta should read the policy for individual plans, while her brother's situation falls under the one for Team and Enterprise plans. Anyone setting up the plugin can do the same: identify the plan they are on, then read the matching policy.